Some tasks draw on subjects an AI model absorbed thoroughly in training, while others need information it lacks. Sorting them in advance tells you where the model's own knowledge is enough and where you must provide the knowledge by way of context, documents, or search. Claude Academy's AI Capabilities and Limitations course has learners record this as an annotation on their task list, flagging every task one way or the other.